**Code review: collecting permission policies from a Managed Agents agent**

This Python function takes the parsed JSON agent object returned by the Claude Managed Agents Create Agent endpoint (`POST /v1/agents`, in beta under the header value `managed-agents-2026-04-01`). It was meant to map tool names to permission policies.

```python
def policies(agent):
    return {t["name"]: t["permission_policy"] for t in agent["tools"]}
```

**Comment 1: custom tools may lack the key.** On an entry with `type: "custom"`, `permission_policy` is optional and can be missing when none was set. The subscript raises `KeyError` in that case. A missing policy stands for `always_allow`, so report it that way.

**Comment 2: toolsets keep their tools one level down.** An `mcp_toolset` entry is identified by `mcp_server_name`, and its per-tool `name`, `enabled` and `permission_policy` values are in `configs`. An `agent_toolset_20260401` entry also uses `configs`.

**Comment 3: expect three policy types.** Agent toolset tools, MCP tools and custom tools all use `BetaManagedAgentsAlwaysAllowPolicy`, `BetaManagedAgentsAlwaysAskPolicy` or `BetaManagedAgentsAutoPolicy`.

```python
def policies(agent):
    rows = []
    for t in agent["tools"]:
        if t["type"] == "custom":
            rows.append(("custom", t["name"],
                         t.get("permission_policy", "absent: always_allow")))
        else:
            group = t.get("mcp_server_name", t["type"])
            for c in t["configs"]:
                rows.append((group, c["name"], c["permission_policy"]))
    return rows
```

**Follow-up.** The revision still ignores `default_config`. For an MCP toolset, that field is the resolved default configuration covering all tools from the server, and it deserves its own row in the report.